**Q: Can I see when Anthropic uses my key? I also spotted some errors in CloudTrail and wondered if I broke something.**

Yes, through your cloud's audit log. With customer-managed encryption keys (CMEK), that log can record each operation Anthropic performs with your key, such as wrapping (encrypting) or unwrapping the data keys that protect your stored data. In some setups you have to turn the logging on yourself, and in those cases it's listed as a setup prerequisite.

An error entry in AWS CloudTrail doesn't necessarily mean a broken configuration, because some entries there are expected errors. Compare what you found against the errors Anthropic describes as expected before treating it as a fault.